"Will I have to repeat myself, or hunt down a brand style document we don't have?" asks Marcus, counsel at a software company whose work is patents and open source. When he onboards with the ip-legal plugin from Anthropic's claude-for-legal repository, its cold-start-interview skill uses his practice mix, meaning the IP areas he selected near the start, to trim the first three parts.

Part 1 (practice-area mix) is pre-filled with his picks instead of being asked again, and the volume follow-up covers only those areas. Part 2 (jurisdiction footprint) asks only the subquestions for areas he practices: a patent-only practice skips the marks question, and a trademark-only practice skips the patents question. Part 3 (practice documents) requests only relevant documents, so a patent-and-OSS practice like his is not asked for brand guidelines.